The maintainer of an open-source documentation-search bot gets a pull request that lets the API discard old search hits during long sessions. Users of the project reach Claude through different providers, so the README needs a compatibility note.

The pull request uses context editing, specifically tool result clearing (`clear_tool_uses_20250919`). The feature is supported on seven platforms and has beta status on every one:

- Claude API
- Amazon Bedrock
- Amazon Bedrock (bedrock-runtime)
- Claude Platform on AWS
- Claude Models on Google Cloud (Anthropic managed)
- Claude Models on Google Cloud (Google managed)
- Microsoft Foundry

One "beta" label in the README is accurate for all of them, since none offers the feature at a different status. The beta header that enables context editing is `context-management-2025-06-27`.